**Why can't my chart-installed agent server log in to Vault with its service account?**

The server Helm chart for self-hosted Claude Managed Agents gives the server's pods no service account token, and HashiCorp Vault's `kubernetes` login method depends on that token. Switch the `secret_store` section to `approle`, which works with the chart:

1. Store the AppRole secret ID in a Secret in the server's namespace.
2. Name that Secret in the chart's `server.extensionFiles.secretName`.
3. Set `approle.secret_id_file` to the mounted file.

Every key of the Secret becomes a file under `/run/cma-server/extension-files/`. For a key named `secret-id`, the login part of the settings is:

```yaml
  approle:
    role_id: <role-id>
    secret_id_file: /run/cma-server/extension-files/secret-id
```

Remove the `kubernetes` line, since exactly one login method may be set.